**Anthropic git proxy: branch pushes only**

The Anthropic git proxy, the feature through which Anthropic serves git for sessions on a Claude Code self-hosted runner, accepts branch pushes only. Two kinds of push fail through it. One is a push that deletes a branch. The other is a push to any ref that isn't a branch, such as a tag. Operators of self-hosted environments, which are in public beta on Team and Enterprise plans, should account for both before turning the proxy on.